Getting, creating, updating and searching are the four operations named by the tools that Claude has for Confluence. Three of the names end in "Content": `getConfluenceContent`, `createConfluenceContent` and `updateConfluenceContent`. The fourth, for search, is `searchConfluence`. These four are the Confluence entries among the tools listed for the Atlassian connector, Atlassian's Rovo MCP Server, in the Claude marketplace.